**Q: After moving our self-hosted Claude Managed Agents server to a model gateway, I see no errors about thinking, so I assume earlier reasoning is preserved. Should I touch `inference.thinking_binding`?**

A clean log proves nothing here. Where `inference.thinking_binding` is off or unavailable, models that omit thinking text by default lose their earlier reasoning without any error, and the `gateway` provider defaults to `false`.

The setting controls whether the server sends the `thinking.block_binding` field and the `thinking-binding-controls-2026-08-01` beta. If your gateway uses `format: anthropic-messages` and forwards both, turn it on. Turn it off if turns fail because a provider or gateway refuses the field or the beta. Some refusals don't fail the turn, since the server resends the call without either one.